# Design note: four cases in which no new automatic review runs

A push to a pull request doesn't always produce a new review from Code Review, the Claude Code pull request reviewer. In four cases the title of the **Claude Code Review** check run states why, and all four accept the same override: a comment of `@claude review` on the pull request.

**An earlier result was kept.** Two titles belong here. With **Code review skipped — no new changes**, Code Review kept an earlier review's result after your latest push. With **Code review not repeated — earlier findings still open**, it also kept the earlier result, and findings rated Important in that review remain open. The second title therefore has a remedy besides the comment, which is to push a fix.

**The organization opted out for one author.** **Code review skipped: PR Steward's own push** means the push went unreviewed because your organization chose to skip Code Review on pushes made by PR Steward.

**The repository's policy asked for nothing.** **Code review not run: no policy rule uses it** appears when the repository has a Claude Approvals policy file and that policy asks for no review on this pull request, so the automatic review didn't run. The comment gets a review for this pull request. To restore automatic reviews, edit the policy so that Code Review is named in a rule that both has a `verdict` and matches the changed files.

These four titles are distinct from **Code review failed** and **Code review timed out**, which report a review that didn't finish.